**One noisy Slack thread, the rest of the channel fine**

Suppose Claude Tag joined a thread to answer a question, and teammates have kept talking there about matters not meant for it. Claude's behavior in the rest of the channel is useful, so a channel-wide change would go too far. The thread-level remedy is to tell Claude, within that thread, to wait for a mention. Claude then stops following the thread while the channel stays unaffected. The message to post there is:

```text
@Claude only respond when I @-mention you
```